# FAQ for organization administrators: Claude Code 2.1.285

The answers describe the Claude Code release of September 29, 2026.

**Can I restrict which API providers a machine uses?**
Yes. The release added `allowedProviders`, a managed setting (one that an administrator controls). The providers it can limit a machine to are the Anthropic API, a custom endpoint, Bedrock, Mantle, Vertex AI, Foundry, Claude Platform on AWS and a Cloud gateway.

**Can a repository weaken the sandbox I require?**
Not through project settings. Since 2.1.285 they cannot turn off or widen an admin-required sandbox. They also cannot swap out the proxy behind a managed deny list, add to a strict allowlist, or reopen reads that managed settings deny.

**What happens to web access if our policy fails to load at startup?**
Team and Enterprise sessions were changed to hold back the WebFetch tool until the organization policy has loaded. The same holds for sessions in which Claude Code can't tell which plan the sign-in belongs to. A user who reports WebFetch missing just after launch may be in this state.

**Do members need a Claude Code seat to send Claude direct messages in Claude Tag?**
That requirement was dropped. On an Enterprise plan, direct messages were extended to members with a Standard or Usage-Based Chat seat, provided that they have Cowork too.